**Every time I ask an AI about my research I get bland, one-size-fits-all replies. Is that simply the limit of these tools?**

Missing context is a likely cause. The AI Fluency for Scientists (beta) course on Claude Academy makes the point that AIs tend to give generic answers unless they have context about your work. Its part titled "Give AI the context and goals it needs" shows what an AI needs to know to be helpful and how to make that context persist between sessions. When you finish that part, you have an AI that already knows your research, your methods and your goals, along with five experiments to try with it.